**Bare-name and scoped deny rules in Claude Code**

A deny rule in Claude Code acts differently depending on its form. A bare tool name, such as `Bash`, removes the tool from Claude's context entirely, so Claude never sees it. Added mid-session, that rule makes the tool uncallable from Claude's next tool call on. A scoped rule, such as `Bash(rm *)`, names a pattern within the tool. The tool stays available, and Claude Code blocks matching calls at the moment Claude attempts them.